After handing a broken integration to engineering, a frontline agent at a retail analytics vendor assumes her part is finished. Two days later the customer writes in, annoyed at having heard nothing, and engineering has not contacted her either.

Two best practices in the customer-escalation skill of Anthropic's customer-support plugin cover this gap. Support should maintain ownership of the customer relationship even after escalating the technical issue. Support should also follow up proactively: "don't wait for the receiving team to come to you."

The skill gives a cadence by severity. Critical issues get an internal follow-up every 2 hours and a customer update every 2-4 hours (or per SLA). High issues get every 4 hours and every 4-8 hours. Medium issues get daily and every 1-2 business days. The customer should be updated even when there is no new information.